Gym members text a scheduling bot built on Claude Sonnet 5.5. Some messages trigger calendar tools, and others just need a short reply. The developer wants the bot to begin without a reasoning pause and assumes that the response will then never contain a thinking block.

For Claude Sonnet 5.5 on the Messages API, the value that turns off thinking is `"between_tools"`, accepted at `high` effort or lower. Claude doesn't think up front, but progress updates still arrive as thinking blocks, so the parser for tool-using requests must allow for them. A request with no tools returns only text, like this Python SDK call:

```python
client = anthropic.Anthropic()

response = client.messages.create(
    model="claude-sonnet-5-5",
    max_tokens=1024,
    thinking={"type": "between_tools"},
    messages=[{"role": "user", "content": "Write a one-line reminder for tomorrow's 7am spin class."}],
)
```

No other field goes in `thinking` alongside this value.